Advisor pairings do not always work in reverse. In the Claude API's beta advisor tool, where an executor model asks an advisor model for strategic guidance, a Claude Opus 4.8 or Opus 4.7 executor accepts Claude Sonnet 5.5 as advisor, yet swapping the roles is invalid. With `claude-sonnet-5-5` as the executor, the valid choices number eleven: Sonnet 5.5 and 5.6, Opus 5, 5.5 and 5.6, plus both Fable and Mythos at versions 5, 5.1 and 5.2.